**My pagination helper stops as soon as a page is shorter than the limit. Is that safe for role permissions in the Claude Enterprise Admin API?**

No, it can miss rows. `GET /v1/organizations/rbac_roles/{rbac_role_id}/permissions` returns the permissions of a custom role, but it leaves out rows for features that aren't enabled for your organization. A page can therefore hold fewer than `limit` rows while `has_more` is still `true`. Decide whether to continue from `has_more`, never from the row count.

The endpoint requires the `read:members` scope. In the Python SDK the call is:

```python
client = anthropic.Anthropic()

permissions = client.beta.organization.rbac_roles.permissions.list(
    "rbac_role_01CdEfGhIjKlMnOpQrStUv", limit=20
)

for permission in permissions:
    print(permission.action)
```